Anthropic's Claude Cowork deployment guide, "Deploying Claude across your organization," says that the employees seeing real results are the ones who embed AI into how work actually gets done. It spells out what that means: AI that reads the same spreadsheets the analysts read, drafts against the same templates the legal team uses, updates the same CRM the sales reps work in, and then hands back finished work rather than suggestions.